Marcus builds an assistant for a garden supply chain. He has crammed customer notes, seasonal planting advice and regional stock lists into one long file, and he worries that the agent will rewrite the advice while updating a customer's notes. Claude Managed Agents lets him split the material into separate memory stores, which are persistent sets of files mounted in the agent's environment at `/mnt/memory/{store-name}`.

One session can attach up to eight memory stores, and each gets its own access level. Marcus can give the customer's store `"read_write"` access while marking the advice and stock stores `"read_only"`. In the Anthropic Python SDK, each store is one entry in the `resources` list passed to `client.beta.sessions.create`. His design has to stay within eight stores per session. Memory stores are in the Claude Managed Agents public beta, and the API may change before general availability.